**Example: an `upstreams` entry with `forward_user_identity`**

The `upstreams:` list in a Claude apps gateway's `gateway.yaml` says where inference goes. This entry sends it to a proxy you run and identifies the developer behind each request:

```yaml
upstreams:
  - provider: anthropic
    base_url: https://upstream-gateway.internal.example.com
    auth:
      api_key: ${PROXY_KEY}
    forward_user_identity: true        # default false
```

The provider stays `anthropic`, `base_url` holds the proxy's address, and `api_key` is read from the `PROXY_KEY` environment variable at boot. The last line needs Claude Code v2.1.233 or later on the gateway, and it belongs only on an upstream that points at a proxy you operate.